# How to run your first Code Mode session in Claude Code

Code Mode is an experimental Claude Code feature, off by default, in which Claude writes JavaScript that makes several tool calls in one step. It works in an interactive `claude` session in a terminal, with Claude Opus 5.5, Sonnet 5.5, Haiku 5.5, Fable 5.2 or a later model.

**1. Check the version.** Run `claude --version`. Code Mode needs v2.1.323 or later, and some setups need more, such as v2.1.331 with a cloud provider. Run `claude update` if yours is too old. When the `stable` release channel doesn't reach the required version, wait for it to catch up or switch to `latest`.

**2. Launch with the variable set to `1`.** On macOS, Linux or WSL:

```bash
CLAUDE_CODE_EXPERIMENTAL_CODE_MODE=1 claude
```

In Windows PowerShell:

```powershell
$env:CLAUDE_CODE_EXPERIMENTAL_CODE_MODE = "1"
claude
```

**3. Confirm.** Before your first Code Mode session, Claude Code asks for confirmation. Select **Yes, turn on Code Mode**, then look near the top of the session for:

```text
Code Mode (experimental) is on · this session can be resumed only with Code Mode on
```

A line saying that Code Mode `will be on after you quit and start Claude Code again the same way` means that it is off for now. Exit, repeat step 2 and check for the `is on` line.

**4. Send a task with many tool calls** in a project you know:

```text
Read every Markdown file in this project and list the links that point to local files that don't exist.
```

**5. Read the JavaScript.** Press `Ctrl+O`, expand a **Code** row, and press `Ctrl+O` again to go back to the conversation.